A weather assistant on the Claude API asks for a forecast through a tool, gets the result, and requests a second lookup. Until that loop of tool calls ends, the application is obliged to hold on to the reasoning portions of Claude's responses and return them with its requests. Once the user moves on to plain chat with no tools, passing that reasoning along becomes optional but advisable, because models that retain earlier reasoning draw on it. The response parts covered by this rule are called thinking blocks.